**What does a PHP app need from Composer to trace Claude requests?**

*I'm wiring up OpenTelemetry for our PHP app's calls to Claude. Do I just require the Anthropic package on its own?*

The install command for the Anthropic PHP SDK names two packages, the SDK itself and Guzzle with the version constraint `^7`:

```bash
composer require "anthropic-ai/sdk" "guzzlehttp/guzzle:^7"
```

A second command applies only when the application doesn't use the OpenTelemetry SDK yet. It installs that SDK with a console exporter, which prints spans so that you can see them before connecting an observability platform:

```bash
composer require open-telemetry/sdk
```

If your PHP app already uses the OpenTelemetry SDK, the first command covers the installation. You then register a tracer provider, the object that creates spans and passes them to your exporter.